**Deleting old reminders saves no tokens and loses reasoning**

A harness that has sent twenty one-turn reminders may try to tidy up by removing the expired ones or regenerating them with current values. On Claude models with preserved thinking (Opus 5.5 and Claude Haiku 5.5 among them), each `thinking` block's `signature` records every message before it, expired reminders included, so either cleanup breaks later reasoning. Nothing is gained either, provided the reminders were turn-scoped system messages sent with `"clear_at": "next_user_message"` under the Claude API beta `mid-conversation-system-clear-at-2026-08-21`: after clearing, they render nothing and use zero input tokens. Leave each one unchanged, down to the byte.